A retirement party for a longtime ferry captain is three weeks away, and Devon, who is organizing it, needs somewhere to send guests for the date, the venue and directions. He has nothing built and only wants to say what he needs.

Within the WeInc plugin for Claude, the make-website component covers this case. It is meant for when the user asks for a website, and the listing gives sample requests: "make me a website", "build a site for my business", "I need a landing page" and "a page for my event". According to WeInc's listing, make-website builds a live-ready WeInc site in seconds.

Devon's need matches the last example closely. With WeInc added to Claude, he could write "a page for my event" and describe the party in the same message.